**Blocked by a daily cap while under the monthly one**

A developer using a Claude apps gateway can have room left in a monthly cap and still be blocked, because passing a daily or weekly cap is enough. Caps for different intervals are checked separately, and exceeding any of them stops requests. One user, group, or organization scope can carry up to three caps this way, one for each interval. The interval is chosen with the `period` field in the spend limits admin API, whose values are `daily`, `weekly`, and `monthly`.